**Making sure every delegate is an agent you created**

A saved (predefined) agent can be held to a few MCP servers by declaring only those in its definition. That technique has no effect on helpers that the lead agent or a workflow defines on the spot, since they take over the lead agent's servers and tools. In the Claude Managed Agents beta, such helpers are allowed by default. Ruling them out means setting `inline_agents` to `{"type": "disabled"}` in `subagents` and again in `workflows`, with at least one entry in each `predefined_agents` list; an empty list gets a 400 error. Amazon Bedrock lacks the `multiagent_20261001` type that holds these settings.